**Q: I'm new to reconciliations. Once I have a row where the ledger and subledger don't agree, can anything in Claude's GL Reconciler plugin tell me where the difference came from?**

That is the purpose of the `break-trace` skill. A row like yours is a reconciliation break, and `break-trace` root-causes it to its source transaction or posting. The skill starts at the break row and follows the audit trail backward to the originating entry on each side of the reconciliation, so both sides are examined rather than just one. It then states what differs between them and why. Within the GL Reconciler plugin, this complements the `gl-recon` skill, which surfaces breaks and classifies each by likely cause.